**Q: I've run screening for years and I assume Tracy AI Interviewer scores the candidates and filters out the weak ones. Is that how it works?**

It isn't. According to its Claude marketplace listing, Qode's Tracy AI Interviewer "does not score, rank or reject people, and never makes a decision about a participant." The listing follows that with "A person decides." What the host receives for each participant is whether they completed the interview and a summary of their answers against the fields the host chose. Any judgment about who moves forward stays with you, and the listing gives hosts a direct instruction: "Review every result yourself before acting on it."